A web developer newly moved to C++ has a Zoom event handler class that the Windows compiler refuses to create, and he has been guessing at fixes for an hour. The message is "cannot instantiate abstract class", which means that required methods are unimplemented. The Windows Meeting SDK guide in the partner-built Zoom plugin (anthropics/knowledge-work-plugins) resolves it in four steps:

1. Read the compiler error carefully, because it lists the missing methods.
2. Look up each method's signature in the SDK header file, for example `auth_service_interface.h`.
3. Add the method to both the .h file and the .cpp file.
4. Use the `override` keyword to catch signature mismatches.

The last step matters because the SDK needs exact signatures: parameter names can differ, but types and order must match. A declaration from the guide's template shows where the keyword goes:

```cpp
void onZoomIdentityExpired() override;
```